Data engineer Amara runs a Python job that chats with Claude about a codebase using the Claude Agent SDK. She wants the job to condense the chat so far and print proof that it happened.

The `/compact` command summarizes older messages. Because it needs history, she runs one `query()` first, then a second with `continue_conversation=True`:

```python
import asyncio
from claude_agent_sdk import query, ClaudeAgentOptions, SystemMessage


async def main():
    async for message in query(
        prompt="Explain what this project does",
        options=ClaudeAgentOptions(max_turns=2),
    ):
        pass

    async for message in query(
        prompt="/compact",
        options=ClaudeAgentOptions(continue_conversation=True, max_turns=1),
    ):
        if isinstance(message, SystemMessage) and message.subtype == "compact_boundary":
            print(message.data["compact_metadata"]["pre_tokens"])
            print(message.data["compact_metadata"]["trigger"])


asyncio.run(main())
```

In Python the proof is a `SystemMessage` whose subtype is `compact_boundary`, with details under `message.data["compact_metadata"]`. It is sent only when compaction ran. A single-shot `query()` raises after an error result, so wrapping the first loop in `try`/`except` keeps the second call reachable.